**Q: Reviewing a PR that puts local and remote session reads behind one shared "retry on 404" helper. Is treating them alike safe?**

Ask the author to split it. The two Claude Compliance API errors respond differently to waiting.

A remote session runs in the cloud and can sit in a provisioning state, `pending`, during which it has no transcript. `Remote session not found.` caused by that state clears when the session starts, so a later retry succeeds.

A local session runs on a user's machine and has no `pending` state at all. As a result, `Local session not found.` has no transient form, and repeating the call gains nothing.

Limit the remote retry to sessions whose `status` is `pending` in `GET /v1/compliance/apps/sessions/remote`, because deleted or unreadable remote sessions return the same 404.